# Before and after: refactoring a Python handler for refused Claude Compliance API deletes

The handler below receives the parsed JSON body of a 403 `permission_error`. The first version compares text.

```python
def next_step(body):
    if body["error"]["message"].startswith("The project's organization has compliance settings"):
        return "use_project_org_key"
    return "create_key_with_delete_scope"
```

That prefix belongs to the refusal from `DELETE /v1/compliance/apps/projects/{project_id}` on a project in the new projects experience. An organization's compliance settings can also block `DELETE /v1/compliance/apps/chats/files/{claude_file_id}` on one of that project's files, and the file delete uses different wording. The code would blame scopes for a refusal that comes from settings.

```python
def next_step(body):
    error = body["error"]
    code = (error.get("details") or {}).get("error_code")
    if code == "organization_requires_own_api_key":
        return "use_project_org_key"
    if code == "organization_compliance_restricted":
        return "stop"
    if error["message"].startswith("Missing required scopes"):
        return "create_key_with_delete_scope"
    return "inspect"
```

Each label maps to an action. `use_project_org_key` means resending with a Compliance Access Key that covers only the project's organization. `stop` means no retry, followed by a conversation with your Anthropic representative if the content must be deleted.

`create_key_with_delete_scope` handles the real scope failure, whose message ends in `Needed: ['delete:compliance_user_data']`. Deletes of chats, files, projects and code artifacts require that scope. Neither `read:compliance_user_data` nor `read:org_audit` includes it, which keeps read-only audit keys from deleting content. Scopes cannot be added later, so a new Compliance Access Key with the delete scope selected is required.

The scope branch still reads the message, since `error.details.error_code` takes priority only when a response carries one. Messages might be reworded over time, and the `inspect` fallback catches that.